**Q: Why is my `stream` variable undefined in a Zoom web video app? I grab it right after creating the client.**

You're asking for it too early. In the Zoom Video SDK for Web, `client.getMediaStream()` works only once `await client.join(...)` has completed; called before joining, it returns `undefined`. The Zoom plugin for Claude, in anthropics/knowledge-work-plugins, flags this as a common mistake in its web reference and contrasts the two orders:

```javascript
// WRONG: returns undefined
const stream = client.getMediaStream();
await client.join(...);

// CORRECT
await client.join(...);
const stream = client.getMediaStream();
```

Move the `getMediaStream()` call below the join.